**Q: Who inherits per-session overrides on a Claude Managed Agents team? Roster is a reviewer by ID plus `self`.**

The coordinator and its `self` copies do, and the reviewer doesn't. When a session is created with `agent_with_overrides`, which overrides agent configuration for that session, the changes reach the coordinator and any copies that it spawns through the `{"type": "self"}` roster entry. Roster agents referenced by ID always run with their own as-created configuration. Overrides never propagate to them, whether the entry is a bare string like `"agent_abc123"` or an object like `{"type": "agent", "id": ..., "version": 4}`.

So in your beta multiagent session, a different setup for the reviewer has to come from the stored agent that the roster references, not from the coordinator's session override.